**Q: When I list Agent Skills through the Claude API's Skills API, what information comes back? I expected to receive each Skill's whole instruction set.**

What you get is metadata: each Skill's name and its description. In the Python SDK, with `client` already configured, this call retrieves it for the Skills that Anthropic manages:

```python
skills = client.skills.list(source="anthropic")
```

That metadata has a job beyond informing you. It is the same information that Claude loads at startup to work out which Skills are available. A Skill's full instructions are not loaded at that point. For the Anthropic-managed set, the listing covers `pptx`, `xlsx`, `docx` and `pdf`.